The wage-hour-qa skill in Anthropic's employment-legal plugin (anthropics/claude-for-legal) requires a tag on every citation to show where it came from. Citations retrieved from a legal research connector carry `[Westlaw]`, `[CourtListener]` or the MCP tool name. Web-search citations carry `[web search — verify]`, citations recalled from training data carry `[model knowledge — verify]`, and those the user supplied carry `[user provided]`. The skill warns that citations tagged `verify` have a higher fabrication risk and should be checked first. The tags must never be stripped or collapsed.